A culinary school runs remote lessons through its own Windows app built on the Zoom Meeting SDK. The program director wants students to rewatch lessons and get more than plain footage, so she asks the school's developer which AI capability covers that.

Among the AI Companion features in the Zoom Meeting SDK for Windows, the match is `SMART_RECORDING`. It provides AI-enhanced recording, and the asset it generates is a recording with AI insights. The other two features leave different assets: `SMART_SUMMARY` a summary document and `QUERY` a transcript.

AI Companion features need to be enabled in Zoom account settings, require host privileges to start, and need a meeting in progress. The call that turns off all AI features takes a flag for keeping or deleting meeting assets. Here `aiCtrl` is the `IMeetingAICompanionController`:

```cpp
if (aiCtrl->IsTurnoffAllAICompanionsSupported()) {
    if (aiCtrl->CanTurnOffAllAICompanions()) {
        bool deleteAssets = false;  // Keep or delete meeting assets
        aiCtrl->TurnOffAllAICompanions(deleteAssets);
    }
}
```